**Q: The forms skill in the StoreConnect Agent Skills plugin is just for login and registration forms, isn't it?**

No, its range is wider. The `storeconnect-forms` skill in the StoreConnect Agent Skills plugin for Claude covers StoreConnect storefront forms in general. It addresses the Liquid form tag, and it covers registered form names and usable fields. Login and register are the first two forms named, but the list continues with account, add-to-cart, cart, the four checkout steps, vouchers and promo codes. A developer building a cart page or a checkout step in a StoreConnect theme is therefore working within this skill's subject, just as one building a sign-in page is.